A training coordinator at a logistics firm, Tomás, has been writing his own check-in questions in a spreadsheet to see whether new developers absorbed what they studied about using Claude on Google Cloud. He would rather rely on checkpoints that come with the material.

The Claude Academy course "Claude with Google Cloud's Vertex AI" has them built in. It contains 9 quizzes. Eight of them close the eight topic modules: accessing Claude with the API, prompt evaluation, prompt engineering techniques, tool use with Claude, Retrieval Augmented Generation, features of Claude, Model Context Protocol, and agents and workflows. The ninth is the final assessment quiz. After that quiz, the course outline lists a completion badge.

Tomás can drop the spreadsheet and use each end-of-module quiz as a milestone in his training plan, with the final assessment quiz as the last step.